Nothing changed in a bicycle shop's catalog cleaner except the model name. The job, which standardizes part names from supplier lists, moved to Claude Opus 5 from a model where thinking is off by default. Its output looks the same, yet each run costs more.

Claude 5 and later models think by default, and the Claude API bills thinking as output. Code carried over from a model that didn't think unless asked now pays for thinking that it never requested.

Renaming parts needs little reasoning, so the developer should lower effort and measure the result. The field to read on each response is:

```text
usage.output_tokens_details.thinking_tokens
```

Comparing that number before and after the effort change shows how much thinking the job has shed.